Nadia only looks closely at a customer once something has already broken. She carries a large book of accounts at a cybersecurity reseller, and her calendar reminder to "check everyone" gets snoozed most Mondays.

A scheduled task in Claude Cowork puts the review on a recurring timetable. She can type /schedule in the prompt or open Scheduled in the Cowork sidebar. Using /pipeline-review, the Sales plugin skill that scores account health, customized to her standards, she enters:

```
/schedule Every Monday at 7am, run /pipeline-review for each account in my book and write the summary to the matching health folder under Accounts. Roll up anything red into one digest at the top.
```

Each week the skill writes a fresh summary to every account's health folder, and the red accounts are gathered into one digest for Nadia to read first.